A `file_id` or base64 data is the way to send a file to the Claude API when the content behind its URL might change during the conversation. This applies to Claude models with preserved thinking, where altering earlier content can invalidate later thinking and fail the prefix check. Because the API compares the bytes it fetched from a URL, new content at an old address counts against you. Choose `file_id` or base64 on the very first request that carries the file.